**Worked example: a non-interactive run on Claude Code 2.1.283**

Suppose a developer scripts Claude Code with `claude -p`, keeps shared instructions in a file, uses an MCP tool that returns images, and collects OpenTelemetry data. Four changes in version 2.1.283 apply.

*Combining instructions.* The flags `--system-prompt` and `--append-system-prompt` each have a text form and a `-file` form, and 2.1.283 accepts both forms together. The developer can supply the shared file through the `-file` form of `--append-system-prompt` and add one line through the text form. The file's text comes first, followed by the line.

*Starting up.* `claude -p` no longer loads the interactive UI, and neither does Claude Code Remote. The auto-mode classifier's rules and the Artifact tool load on first use instead of at launch. The first request is also faster because it reuses the preconnected API connection.

*Working with an image.* When the MCP tool returns an image, Claude Code now also saves it to a file. Bash, Read and other tools can then open it.

*Recording the output.* The developer sets one variable before the run:

```bash
export OTEL_LOG_TOOL_CONTENT=1
```

With that set, the MCP tool's output is added to the `tool.output` span event, as are WebFetch and WebSearch outputs.

The developer can later inspect the tools with `/mcp`. Its tool list now shows more tools at once, scrolls with the page keys and mouse, and puts a warning icon on tools the organization blocked.